Whether a call may receive a running result (a `tool_result` with `status: "running"`) depends on two questions. Is the tool a custom tool, and does the request still define it? Both answers must be yes. For example, an agent that removes `run_tests` from `tools` can't treat a `run_tests` call as async in that request. This is the eligibility rule for async tools on the Claude Messages API, a feature of Claude Opus 4.8 and newer models.